Which ID identifies the call that a custom tool result belongs to in Claude Managed Agents? It is the ID of the event that requested the tool, the `agent.custom_tool_use` event, for example `sevt_abc123`. The session ID has a separate place as the first argument of `send`. In the Anthropic Java SDK's beta API, the event's ID goes into `customToolUseId` on `BetaManagedAgentsUserCustomToolResultEventParams`. Calls with `evaluated_permission` of `deny` are never run or answered, and `ask` calls are confirmed before the tool runs.

```java
String requestEventId = "sevt_abc123"; // from the agent.custom_tool_use event

client.beta().sessions().events().send(session.id(), EventSendParams.builder()
    .addEvent(BetaManagedAgentsUserCustomToolResultEventParams.builder()
        .customToolUseId(requestEventId)
        .addTextContent("All 42 tests passed.")
        .build())
    .build());
```